**Q: My understanding is that Draup for Sales can show both what software a company runs and which outside firms it outsources to. Have I got that right?**

Yes. Draup's listing in the Claude marketplace describes these as two categories of Draup for Sales. Under technology, the plugin shows the products an account uses and its dated technology adoptions, meaning adoptions that carry a date. Under outsourcing and deals, it shows the service providers that the account works with and the workloads for which it works with them. Both kinds of answer are grounded in Draup's proprietary data, and the connector only retrieves that data, without changing anything in the user's Draup account.